Deciding midway through a conversation to start or stop caching the advisor model's transcript has two costs in the Claude API's beta advisor tool. Toggling produces cache misses, and because the change modifies the request's `tools`, the request that follows can fail with a 400 error. Make the choice at the start of the conversation and leave the `caching` setting on the `advisor_20260301` tool definition untouched afterward.